A new name, logo, or homepage on a live Sign in with Claude OAuth app (beta) saves at once and sends the app back to Anthropic for review. People can usually still sign in during that review, but they see the homepage's hostname where the app's name and logo would be. Access drops to test users only if Anthropic declines the change or hasn't approved it after 14 days. Making another change doesn't restart those 14 days. A new homepage hostname limits sign-in to test users until approval.